**Many tools, few relevant per request**

Some Claude API applications carry a big library of tools, although a single request calls for just a handful. Putting every definition into the context window fills it with material that the request does not need. The alternative is to let Claude find the relevant tools on its own, dynamically, as the request requires them. The server-side tool that provides this discovery is the tool search tool.